**New hire here. Could my company have its own rules for how we use Claude, and who would know them?**

It could. An organization on a Claude for Work plan, which is either Team or Enterprise, may have its own internal policies on how the plan is used. Ask your organization's Primary Owner for guidance on them. The Primary Owner is the designated person who manages members' Work accounts and all associated data.

The same person is also the contact for details of the agreement between Anthropic and your organization, which governs the use of your Claude for Work plan account.